**Some Zoom docs page titles end in `| MSDK | And`. That marks a different API variant for Android, doesn't it?**

No. The Zoom plugin for Claude, part of anthropics/knowledge-work-plugins, addresses this in the Android versioning and compatibility reference of its Meeting SDK skill. It describes endings such as `| MSDK | And` as suffix artifacts that appear in some page titles of Zoom's Meeting SDK Android docs. According to the plugin, they indicate inconsistencies in how the documentation was generated, not functional API differences. A page with that suffix should therefore not be read as describing a separate API because of its title.